A user who has just had intervention details drafted is told to review them and then move on to the fourth step, which covers assessments and statistics. That advice arrives in a brief on-screen recap that also carries a DRAFT disclaimer, the name of the intervention, the protocol's version and date, whether the step completed, which protocol sections are done and how large the updated file is. Claude shows this recap as the closing action of Step 3 in Anthropic's clinical-trial-protocol skill.